`chat_cowork_unified_metrics.chat.distinct_conversation_count` counts distinct chat conversations a user took part in while Chat and Cowork unified (Cowork's features inside claude.ai chat) was on. A chat can be left out on a day when all its messages count in `sessions.message_count`. The value is approximate in date-range mode, with typical error under 2%, and null on aggregated rows where a distinct count cannot be computed. It is returned by the Claude API's List User Activity endpoint (`GET /v1/organizations/analytics/users`), which needs a Claude Enterprise plan and `read:analytics` scope.